Exactly one X.509 CA certificate, PEM-encoded, free of private-key material and no larger than 8KB (a maxLength of 8192): that is what a request may submit when registering a certificate on a tunnel. PEM text with several certificates, or with a private key included, does not meet the requirement. The text is sent as a string in the `ca_certificate_pem` body parameter of Create Tunnel Certificate, part of the Claude API's Tunnels API in research preview.